On Claude Models on Google Cloud (Anthropic managed), IAM treats a whole skill differently from one of its versions. Making a skill with `POST /v1/skills` needs `skills.create`, and removing it with `DELETE /v1/skills/{skill_id}` needs `skills.delete`. Those names don't carry over to versions. Adding one through `POST /v1/skills/{skill_id}/versions`, or removing one through `DELETE /v1/skills/{skill_id}/versions/{version}`, requires `skills.update`. Both `roles/claude.user` and `roles/claude.admin` include the three permissions.